# Worked example: Priya wires Discord into Claude Code

Priya wants to message her running Claude Code session from Discord. She uses the Discord channel, a plugin whose MCP server pushes bot messages into an open session. Channels are a research preview, unavailable on Amazon Bedrock, Google Cloud's Agent Platform and Microsoft Foundry. Priya signs in through claude.ai (a Console API key also qualifies), keeps feature-flag fetching on, has Bun installed, and belongs to a Team organization that has enabled channels, as Team and Enterprise organizations must.

In the Discord Developer Portal she clicks **New Application** and names it. Under **Bot** she creates a username, clicks **Reset Token** and copies the token. She then turns on **Message Content Intent** under **Privileged Gateway Intents**.

To invite the bot, she opens **OAuth2 > URL Generator**, selects the `bot` scope and ticks View Channels, Send Messages, Send Messages in Threads, Create Public Threads, Read Message History, Attach Files and Add Reactions. Opening the generated URL adds the bot to her server.

At the Claude Code prompt she installs the plugin, then saves the token:

```
/plugin install discord@claude-plugins-official
/discord:configure <token>
```

The second command writes `~/.claude/channels/discord/.env`. She could have set `DISCORD_BOT_TOKEN` in her shell before launch instead.

She exits and restarts:

```bash
claude --channels plugin:discord@claude-plugins-official
```

Next she starts the plugin's MCP server with her token:

```
/mcp reconnect plugin:discord:discord
```

After `Reconnected to plugin:discord:discord` appears, she DMs the bot and receives a pairing code. Two commands finish the job, and the second limits direct messages to her account:

```
/discord:access pair <code>
/discord:access policy allowlist
```